**Submit for review**, in the developer portal at claude.ai/directory/manage, starts a scan of your plugin by Anthropic's directory. The scan covers the newest commit on the tracked branch or tag, which is the branch or tag that the directory follows for new versions. Every scan does two things: it validates the plugin against the directory's rules again, and it runs a security scan.